Having no obvious gaps, assuming eval coverage is proper, is all that a near-perfect score on an analytics agent's question/answer tests can establish; wrong answers remain possible. Anthropic's data team still sets the target at ~100% on these offline evals. Where a semantic layer of compiled metric and dimension definitions exists, it also expects each correct answer to go through that layer. The guidance appears in "How Anthropic enables self-service data analytics with Claude," published June 3, 2026.